Console Admin API keys (`sk-ant-admin01-...`) made before a linked Claude Console organization accepted the Enterprise Frontier Safeguards (EFS) and Enterprise Data Controls terms may not be able to read its Compliance API activity. Such an older key can fail with "Insufficient scope: Activity Feed" or "Key not restricted to the organization". Create a new Console Admin API key after accepting the terms. The new key is restricted to that one organization, so the other organizations under the Claude Enterprise parent stay out of its reach.